# Worked Example: Blocking `claude-opus-5-5` in Claude Code

Anthropic's changelog presents the `deniedModels` managed setting for Claude Code with an example `managed-settings.json` file, and the model blocked in that file is `claude-opus-5-5`. This walkthrough follows the same case. The changelog entry is aimed at IT and admins, and the account types it lists are Team, Enterprise and API.

**The starting point.** Suppose an admin manages Claude Code for an organization. The organization's `availableModels` setting, which is its list of allowed models, currently allows `claude-opus-5-5`. The admin has decided that this model should not be used.

**The change.** In `managed-settings.json`, the admin names `claude-opus-5-5` in the `deniedModels` setting, as Anthropic's illustration does.

**The conflict.** Two settings now say different things about the same model:

1. `availableModels` allows `claude-opus-5-5`.
2. `deniedModels` blocks `claude-opus-5-5`.

**The result.** The model is blocked. Anthropic describes `deniedModels` as a setting that "blocks specific models, even when your list of available models allows them." Being allowed by `availableModels` does not override a block in `deniedModels`, so the admin's decision holds although the list of available models still permits `claude-opus-5-5`.

**Check your understanding.** Which setting decides the outcome when a model is allowed by `availableModels` and named in `deniedModels`? The `deniedModels` setting does, and Claude Code blocks that model.